After tidying up the HTML of her choir's rehearsal page, a volunteer webmaster finds that the embedded video meeting no longer appears. The console says `ZoomMtg is not defined`.

Her page loads the Zoom Meeting SDK for Web from the CDN with script tags, and the troubleshooting guide in the Zoom plugin for Claude traces this message to scripts that were not loaded in the correct order. Five vendor libraries come first (React, React DOM, Redux, Redux Thunk and Lodash), and the SDK script comes last. The guide says to load them in this exact order, where `{VERSION}` stands for the SDK version:

```html
<script src="https://source.zoom.us/{VERSION}/lib/vendor/react.min.js"></script>
<script src="https://source.zoom.us/{VERSION}/lib/vendor/react-dom.min.js"></script>
<script src="https://source.zoom.us/{VERSION}/lib/vendor/redux.min.js"></script>
<script src="https://source.zoom.us/{VERSION}/lib/vendor/redux-thunk.min.js"></script>
<script src="https://source.zoom.us/{VERSION}/lib/vendor/lodash.min.js"></script>
<script src="https://source.zoom.us/zoom-meeting-{VERSION}.min.js"></script>
```

She puts the six tags back into that sequence.